**Decision guide: where to look when Workload Identity Federation fails**

Workload Identity Federation (WIF) authenticates a workload to the Claude API in two stages. A JWT is exchanged at `POST /v1/oauth/token` under a federation rule, and the minted token is then used on API requests. The status code and the stage indicate where to investigate.

**The exchange returned 400.** Read the response message, which states the fault. `invalid_request_error` covers a required field left out of the body, a malformed `fdrl_` value in `federation_rule_id`, and a `workspace_id` that is neither a well-formed `wrkspc_...` ID nor `default`. Searching the authentication history is pointless in this case, since requests rejected before the rule's organization is confirmed are not recorded there.

**The exchange returned 401 and a history entry exists.** Open https://platform.claude.com/keys/workload-identity?tab=history in the Claude Console and read the deny reason. `match_subject_prefix` points to a `sub` claim that the rule's `subject_prefix` rejected. `workspace_id_required` says that the rule spans multiple workspaces and the request named none.

**The exchange returned 401 and no entry matches.** The usual explanation is that Anthropic did not recognize the `federation_rule_id`. A nonexistent rule, an archived rule, and a rule that the JWT is not authorized for all share one `authentication_error`, which prevents enumeration. Verify the ID in the Claude Console and check that the rule has not been archived.

**The exchange succeeded, but a Claude API call returned 403.** The minted token's scope does not grant access to that endpoint. Review the `oauth_scope` set on the federation rule.